A log that you wanted for an incident review, a process left running, a file written somewhere other than a `/workspace` volume: each of these is at risk when an agent is paused on a self-hosted Claude Managed Agents server. Pausing ends the sandbox of every one of the agent's sessions, and a session being idle offers no protection. Don't count on getting that state back when the agent returns to service, since the unpause step restores none of it.